Someone watching a `claude -p` run (Claude Code's non-interactive mode) sit idle after Claude's turn can learn what it is waiting on. Five seconds into the wait, provided stderr is a terminal, a status line naming the background work goes to stderr. If the output format is `json` or `stream-json`, there is a further condition: stdout must not be a terminal. A script's JSON never contains the message, whose opening words are `Waiting for background work to finish`.